`browser_toolset_20260801` identifies the browser use tool, which is meant for tasks that take place inside webpages. Claude Opus 4.8 supports this tool on Claude Platform. It is available alongside the model's support for computer use, which comes through different identifiers: the `computer_toolset_20260801` toolset and the `computer_20251124` tool version.